**Q: Sanity check from someone who has run the initiating-coverage workflow a few times: once the research has been copied in with its charts, I should have roughly a dozen finished pages, yes?**

Yes, about 12. Phase B of Task 5 (Report Assembly) in the initiating-coverage skill, part of Anthropic's financial-services repository, is the phase that copies the Task 1 company research into the Word report and inserts charts from Task 4. Its expected result is pages 6-17 complete, containing 6-8K words and 8-12 embedded charts. The whole report is larger, at 30-50 pages and 10,000-15,000 words, and Phase C then adds the financial analysis, which requires new writing.